At a drone-mapping startup's design review, someone poses a what-if: suppose the vendor roles on the Amazon S3 bucket linked to Claude misbehaved. Could they switch off the safety settings and then wipe old file versions?

For customer-owned storage under Enterprise Frontier Safeguards (EFS, a Claude Platform beta), the answer under `slab/` is no. The bucket's lifecycle rules are the only thing able to permanently delete an object version there. Two conditions keep that true: versioning remains on, and the bucket policy retains `NobodyHardDeletesSlabVersions`, the statement that denies `s3:DeleteObjectVersion` under `slab/` to all people and roles.

Anthropic's roles have no way to loosen either condition, since they can't change versioning, the bucket policy, or the lifecycle rules. The startup's part is to leave versioning on and that statement in place. The guarantee covers `slab/` and not other prefixes.